**Local audit log for Chat and Cowork**

The local audit log is a record that Chat and Cowork sessions write to the user's disk in Claude Desktop on Claude for Government. It captures prompt text, Claude's responses, tool inputs and results, and permission decisions. The log remains where it is written, because the app does not transmit it off the device.